Three skills ship in a sample Claude Code plugin whose manifest has no `skills` field at all. Each one sits in a separate directory under `skills/` with its `SKILL.md` and a `references/` folder, and some also carry `examples/` or `scripts/` folders. The skills are kubernetes-ops, terraform-iac and ci-cd-pipelines, and the plugin is enterprise-devops, from the advanced example of plugin-dev's plugin-structure skill in Anthropic's anthropics/claude-plugins-official repository.